**My historian export cuts off about an hour before the machine stopped. I assume Claude for Manufacturing's breakdown-diagnosis skill shouldn't treat that as data on the failure itself?**

You assume correctly. The breakdown-diagnosis skill tells Claude to verify that the sensor window, the stretch of logged sensor data pulled from before a failure, actually covers the event. An export that stops an hour early is the very example its reference uses. In that case Claude is to say so, and the instruction is explicit: "do not reason from adjacent data as if it were the event." The reference calls doing that the highest-risk error available when working with sensor evidence.